**Q: Last time I built a knowledge graph, the modeling work was the slow part. Don't I still need to label data and train models before Claude is any use here?**

No labeling or training is needed for extraction. The traditional route had three components: a named-entity recognizer trained on your domain, a trained relation classifier, and hand-written entity-resolution heuristics for merging duplicate names. You also had to maintain all three as your data shifted. In the Claude Cookbook guide "Knowledge graph construction with Claude", each of those stages is a prompt to Claude. Typed entities and subject–predicate–object triples come out of arbitrary text through structured outputs, with no training data. The guide's Python code sends extraction to `claude-haiku-5-5` and entity resolution to `claude-sonnet-5-5`.